`ClusterSPIFFEID`, a resource in spire-controller-manager, emits SPIFFE IDs of the form `spiffe://<trust-domain>/ns/<namespace>/sa/<service-account>` by default. That is one common scheme; another, used for VM and bare-metal workloads, is `spiffe://<trust-domain>/host/<hostname>/<service>`. Operators define these path conventions themselves, so when writing an Anthropic Workload Identity Federation rule for the Claude API, shape its `subject_prefix` matcher to the scheme that your registration entries actually use.